Priya runs the internal tools for a logistics company that builds on AWS. Over a quarter, her team created several Claude agents on Amazon Bedrock, and one of them, a prototype for drafting shipment notices, is no longer used. Until now she has been adding "OLD" to a spreadsheet of agent IDs to mark which ones are retired.

Claude Managed Agents on Amazon Bedrock has an endpoint for this job, Archive Agent, which is in beta in the Claude API. She sends a POST request to this path:

```
POST /anthropic/v1/agents/{agent_id}/archive
```

Priya replaces `{agent_id}` with the prototype's identifier. The HTTP method is POST, and the action is named by the `/archive` segment at the end of the path. A successful call answers with status 200 and the agent object.